# Execution and reach: two separate properties of a session

Every session in Claude Managed Agents (beta, header `managed-agents-2026-04-01`) that uses MCP servers has two properties that are easy to confuse. The first is where the agent's code runs: in Anthropic's cloud sandboxes, or in a self-hosted sandbox, where an environment worker process on your own infrastructure executes each tool call. The second is how Anthropic reaches MCP servers that live in your network, which is the job of MCP tunnels. Neither feature depends on the other, so you can adopt one alone.

The combinations look like this:

| Code runs in | MCP access | What it gives you |
|---|---|---|
| Anthropic's cloud sandbox | Tunnel | The session reaches a private MCP server without a self-hosted sandbox |
| Self-hosted sandbox | Public MCP server | Local execution with no tunnel |
| Self-hosted sandbox | Tunnel | Execution and tool access both stay inside your boundary |
| Self-hosted sandbox | Server wrapped as custom tools | Your worker serves the tools, so the tunnel is skipped |

The first row is the one that developers tend to overlook. Suppose an MCP server sits in front of a database, or in front of an internal API behind your firewall. That placement alone is no reason to run a worker, because a cloud-sandbox session can connect to the server through a tunnel.

The last three rows show that self-hosting leaves the MCP question open. A self-hosted session may call public servers or tunneled ones. It also has a route with no tunnel at all: wrap the MCP server as custom tools and let your worker serve them.